**We look at the same warehouse number every week, and someone always has to remember to ask for it. Can Claude Tag just post it?**

It can, using a routine, which is standing work that Claude Tag runs on a schedule. With Claude Tag connected to your data warehouse, you can have it run the query and post the chart at a regular time. A number your team checks weekly fits well, and a post every morning works too. When you ask for it, specify the format and the time zone.